**When I translate exceptions from Python to TypeScript I usually reword the messages to read better. Would the toml difference report in Anthropic's code-migration-kit have allowed that?**

Not under its proposal. Amendment 8 of the run1-toml difference report in the code-migration-kit-with-claude-code repository proposed an exceptions row for rulebook section S2. Encoder-side Python `ValueError` would map to JavaScript `Error`, and Python `TypeError` to JavaScript `TypeError`, with byte-identical messages. The report's reasoning was that messages are part of the parity surface, the observable behavior compared against the original toml 0.10.2 encoder. The row was needed because the rulebook had left the mapping unanswered: Translation A, the rulebook-driven port, had improvised it twice.